Every Monday, Yusuf opens a terminal and asks Claude Code for the same rundown of his hobby project's open issues. He would like it to happen by the clock, without him being at the keyboard.

The Claude Code GitHub Action handles this with two additions to a workflow: a `schedule` trigger holding a cron expression, and a `prompt` input that tells Claude what to do. For example, this trigger fires at 09:00 UTC each day:

```yaml
on:
  schedule:
    - cron: "0 9 * * *"
```

Two GitHub rules affect Yusuf. Scheduled workflows run only from the default branch, so the file does nothing on a timer while it sits on a feature branch. In public repositories, GitHub also disables the schedule after 60 days without repository activity, which matters for a project he touches only occasionally.